# Four misconceptions about Message Batches

The Message Batches API processes large groups of Messages requests asynchronously. Developers new to it often bring the following assumptions, each of which is wrong.

**"A big batch will use up the rate limits my live application needs."** Batch usage leaves Messages API rate limits untouched. Batches are governed by their own limits, which are based on HTTP requests and on how many requests are waiting to be processed.

**"A shared system prompt guarantees cache hits."** Prompt caching lets requests reuse content marked with `cache_control`, and it is supported in batches. A hit is never promised, though. Asynchronous batch requests can run concurrently and in any order, so caching operates on a best-effort basis.

**"Anyone in my organization can read any batch."** The boundary is the Workspace. A batch and its results are isolated in the Workspace where the batch was created, reachable through API requests made in that same Workspace or by users who hold permission to view Workspace batches in the Console. The ability to download results in the Console can be disabled at two levels: across the organization or per workspace.

**"Only the number of requests limits a batch."** Size counts too. A batch holds at most 100,000 requests or 256 MB, whichever is reached first, so a modest number of very large requests can hit the size limit. When the total exceeds 256 MB, the API might respond with a 413 `request_too_large` error. If size is not the cause of a problem, verify that all requests use supported models and that the batch has not been canceled.